A solo developer is building a recipe-planning website and expects that many visitors already have Claude accounts. She would prefer not to make them fill in another registration form.

Signing in with Claude fits this goal. Launched in beta on December 16, 2026, it lets users sign up or sign in with their Claude account from a connector, an app, or a website, so it serves both her new visitors and her returning ones.

She doesn't have to request access first. The steps are:

1. Create an app for signing in with Claude in the Claude Console.
2. Test it with up to 10 test users.
3. Publish it for review.

The limit of 10 matters for her planning: a trial with thirty friends won't fit in the test stage. Her launch schedule also needs to include the review that follows publishing.